Two robotics students are about to make their private GitHub project public. They have several worries: whether the repository is in good shape, whether its front page will turn up in searches, whether a password was left in the files, and what to do first on release day. They also built an MCP (Model Context Protocol) server and want it entered in registries.

The Claude marketplace listing for GitHub SEO Skill by Devkind names five areas that line up with these worries. According to the listing, the plugin covers a repo audit, a search-ready README, a pre-publish secret scan, launch order and MCP registry submissions.

For the students, the audit concerns the state of the repository, the README item concerns its introductory file, and the secret scan comes before publishing. Launch order addresses the sequence of the release, and MCP registry submissions apply to their server.